**Q: I'm writing the state machine for async tools on the Claude Messages API. Which branches must it handle after I send a running result?**

Three. A running result is a `tool_result` with `status: "running"`, sent right away for a slow call, and Claude's response to it takes one of these forms:

1. **It calls `wait`.** Hold that call unanswered until the slow tool finishes, then answer it together with the outcome.
2. **It calls other tools**, because it has other work. Answer them as usual, and put the slow tool's result in the next message you send after it finishes.
3. **It ends its turn**, telling the user something and calling no tool. This is normal. Send the finished result in a new `user` message.

The wait tool has to be declared in `tools`.